On election night, a newsroom's asynchronous Python service asks Claude to write a short blurb for every precinct as results land, which puts many requests in flight together. The engineer wants to know whether the networking layer under the client can be swapped for one suited to that load.

For high-concurrency async workloads, the Anthropic Python SDK offers an aiohttp backend in place of its default httpx2 backend. It takes an install extra and one constructor argument. First comes the extra:

```bash
pip install "anthropic[aiohttp]"
```

Then `DefaultAioHttpClient` is passed as the `http_client` of `AsyncAnthropic`, the SDK's async client for the Claude API:

```python
from anthropic import AsyncAnthropic, DefaultAioHttpClient

async with AsyncAnthropic(http_client=DefaultAioHttpClient()) as client:
    ...
```

The precinct requests go inside the `async with` block. Without that argument, the async client stays on httpx2.